How does a client know that it has read the last page of a Claude API list? On the many list endpoints that use page cursors, the response field for the next cursor is `null` once there are no more results. That field is `next_page`. While it holds a value, the client sends that opaque cursor back in the `page` query parameter and reads the new items from the `data` array. The `limit` query parameter caps how many items each page returns. The Message Batches API is one of the endpoints that paginate differently.